**Q: Rate limits for Claude on Google Cloud: what's limited? And is pay-as-you-go the only option?**

Claude models on Google Cloud have quotas, which are per-minute limits on three things: requests, input tokens and output tokens. These limits apply for each model family and endpoint location. Pay-as-you-go is not the only way to buy capacity. Google Cloud also offers provisioned throughput, under which a customer pays a fixed fee for reserved capacity instead. Anthropic's October 27, 2026 article on managing Claude Code costs lists both quotas and provisioned throughput among the native Google Cloud capabilities for tracking and controlling Claude spend.